Nobody on a newsroom's tools team can tell which history changes in their fact-checking assistant are intentional. A monitor compares each request with the previous one and reports every difference in the earlier part of the chat, planned or not. The assistant uses Claude Sonnet 5.5 through the Claude API.

On Claude Sonnet 5.5, preserved thinking checks each `thinking` block against its prefix: the `system` prompt, the `tools` and the messages before it. Unplanned prefix edits lose reasoning or fail requests. Compaction, the replacement of older history with a summary, also alters what goes out, but deliberately.

Name compaction in the logs as the one sanctioned boundary where the prefix legitimately changes. The team writes an explicit compaction entry whenever it occurs. A difference that lines up with such an entry is expected, and a difference anywhere else is an edit to track down.